**Q: I'm kicking off a Claude smart report right before I leave for the day. Do I have to come back once it finishes to send it to my department heads?**

You can set that up now. Smart reports on Claude Enterprise can be pre-shared, either while you're creating the report or while it's still generating. The creation flow includes a step where you choose who to share the report with.

The people you add can open the report as soon as it's ready, and the admin doesn't have to set up sharing again. That helps because reports usually take a few hours to generate, and longer at busy times. Recipients open the report through the sharing link, which works only for them and for admins who can already view reports.